Claim, evidence and reasoning form the structure of a middle-school writing task, with the structure modeled for students in grades 6 and 7 and a counterclaim added by grade 8. Just before writing, the class works on one or two Tier 2 vocabulary words and a single craft focus, where spotting the craft is not enough and students analyze its effect. These two phases, Vocabulary & Craft and Writing Task, belong to the grades 6–8 ELA arc of the `k12-lesson-plan-creation` skill published by Anthropic.